**`ANTHROPIC_API_KEY` and `ANTHROPIC_AUTH_TOKEN` in the Anthropic Rust SDK**

`ANTHROPIC_API_KEY` and `ANTHROPIC_AUTH_TOKEN` are the two environment variables that decide whether the Anthropic Rust SDK runs its fallback credential search. That search, carried out by the builder's `build` method, covers the profile named by `ANTHROPIC_PROFILE`, a workload identity and the active profile. It runs only when both variables are unset. One of them is enough to stop it, so removing just one has no effect while the other remains. To clear both in a shell:

```sh
unset ANTHROPIC_API_KEY ANTHROPIC_AUTH_TOKEN
```